**Quick check: @Claude settings flow from the organization down to the workspace and then to the channel?**

Yes. According to the claude-tag-troubleshoot plugin in Anthropic's anthropics/claude-tag-plugins repository, settings for @Claude (the agent that replies when tagged in a connected chat surface) inherit in the order organization → workspace → channel. The organization comes first in that chain, the workspace second and the channel last. The plugin's `config-guide` skill includes an inheritance table, along with best practices, for anyone who wants the reference while configuring the agent.